**Why is my fallback credit token "not valid" for the model I chose?**

*I thought that after a refusal I could retry on whichever Claude model I liked and keep the credit.*

The choice is restricted. With fallback credit (beta, header `fallback-credit-2026-07-01`), the token from a refusal is redeemable on a permitted fallback model for that refusal. Any other model produces this 400 `invalid_request_error`, with your model named in the placeholder:

```text
fallback_credit_token: is not valid for model `{model}`
```

Two fixes are open to you. Switch the retry to one of the permitted fallback models, or keep the model that you picked and remove the token from the request.